**Q: PostgreSQL died when the disk filled on our self-hosted Claude Managed Agents Compose stack. Space is back. Can I restart from the same shell that I use for API calls?**

Only after you clean it up. If `ANTHROPIC_BASE_URL`, `ANTHROPIC_API_KEY` or `ANTHROPIC_AUTH_TOKEN` is set, Compose passes the values to your server, which uses them for model calls. Unset them first.

With extra Compose files, list every file in `COMPOSE_FILE`, including `docker-compose.yml` and any `docker-compose.override.yml`. Export a custom project name as `COMPOSE_PROJECT_NAME`. From the Compose directory, for a stack with one extra file:

```bash
unset ANTHROPIC_BASE_URL ANTHROPIC_API_KEY ANTHROPIC_AUTH_TOKEN
export COMPOSE_FILE=docker-compose.yml:docker-compose.egress.yml
docker compose restart postgres
docker compose up -d
```